**I have an API key for Microsoft Foundry. Does it go in `ANTHROPIC_API_KEY` on my self-hosted Claude Managed Agents server?**

No, use `ANTHROPIC_FOUNDRY_API_KEY`. When `inference.provider` is `foundry`, the server ignores `ANTHROPIC_API_KEY` and takes the Foundry key from its own variable in the server's environment.

Where you set it depends on the install:

* **Docker Compose:** Pass `ANTHROPIC_FOUNDRY_API_KEY` to the server in the Compose stack. If that changes `.env` or `docker-compose.yml`, run `docker compose up -d`, because a restart doesn't reread them.
* **Kubernetes:** Put the variable in the `cma-server-upstream` Secret.

Check your server values file before editing the Secret. If it has `earlierNames: true`, the Secret goes by another name, so look up the earlier object name for it.